# Version guide: two permission behaviors that changed in Claude Code

Habits formed on older Claude Code versions can mislead in two places.

| Action | Earlier behavior | Behavior from that version on |
| :- | :- | :- |
| Running `/permissions` while Claude works | Before v2.1.234, the command was queued until the turn finished | The dialog opens, and rule changes apply from Claude's next tool call in the same turn |
| `Shift+Tab` in a file prompt's comment field | Before v2.1.235, it approved the action for the rest of the session and discarded the comment | It closes the field, just as `Tab` does |

**Editing rules.** From v2.1.234 on, you can add or remove a rule mid-turn without waiting for Claude to finish.

**Commenting on file prompts.** The comment field is the note that you open with `Tab` on **Yes** or **No** in a permission prompt, such as one for Edit or Write. `Enter` sends the answer with the note, or without one when the field is blank. `Tab` closes the field and leaves the prompt unanswered, and the typed text is sent only if you press `Tab` once more before answering.

The old `Shift+Tab` behavior could work against the user's intent. Someone typing a reason for refusing an edit expects Claude Code to deliver it as the denial reason, after which Claude carries on working. Before v2.1.235, the keystroke produced an approval and dropped the note. That approval was limited in time, because file-modification approvals last until the session ends and aren't saved to a settings file. By contrast, "Yes, and don't ask again" for a Bash command is permanent for that repository and command.